**Q: Our team struggles to keep context straight across tickets. How do Gambit Robotics' engineers work with Claude Code day to day?**

Gambit Robotics faces the same issue. Anthropic's case study says most of its engineering involves complex, stateful logic, and keeping context straight across workstreams is the hardest part. The team runs multiple Claude Code context windows in parallel, for different tickets, and reviews the output with custom checks and tooling. Claude Code's plan mode proved especially useful for re-establishing context when returning to a task. That cut ramp-up time and made it easier to ship features and fix bugs. Co-founder Nicole Maffeo said, "Claude Code has turbo-boosted our development velocity."